Each morning, a podcast production studio wants a plain log of what its show-notes agent did overnight. The developer's first attempt kept a process running all night with a live connection open, only to write each event to a file.

Claude Managed Agents offers polling as an alternative to streaming. A session, which is one run of a stored agent, has a list of events that the Ruby SDK can read on demand through the `client.beta` namespace. Calling `auto_paging_each` on the result walks through every page, so the script needs no paging logic of its own.

```ruby
require "anthropic"

client = Anthropic::Client.new

client.beta.sessions.events.list(session.id).auto_paging_each do |event|
  puts "#{event.type}: #{event.id}"
end
```

Any filter added later has to treat `event.type` as a Symbol: compare it with `:"agent.message"`, not with the string `"agent.message"`.